`beta.messages.tool_runner` in the Anthropic Python SDK runs a computer toolset (`computer_toolset_20260801`) when the driver instance is passed in `tools`. Below, `MyDesktop` is your subclass of `BetaAbstractComputerToolset20260801`, `backend` is what reaches your desktop, and `confirm` is your callback that approves calls. The runner never closes the desktop, so the `with` block takes care of that.

```py
from anthropic import Anthropic
from my_desktop import MyDesktop, confirm

with MyDesktop(backend, confirm=confirm) as desktop:
    runner = Anthropic().beta.messages.tool_runner(
        model="claude-sonnet-5-6",
        max_tokens=1024,
        tools=[desktop],
        messages=[{"role": "user", "content": "Open the calculator and compute 17 * 23."}],
    )
    for message in runner:
        print(message)
```